**`server/discover` and Claude's choice of MCP version**

`server/discover` is the call that Claude uses to ask a remote Model Context Protocol (MCP) server which specification versions it supports. To be used on version 2026-07-28, the server must reply within a second or two and include `2026-07-28` in `supportedVersions`. If the reply is slower or the version is absent from that list, Claude uses the older `initialize` handshake. This matters for elicitation (form and link requests for the person's input), which servers shouldn't rely on in Claude on version 2025-11-25 and earlier.